**I attached the bundle straight to the channel, and my Claude Tag routine still gets refused when it calls our gateway. I thought direct attachment always fixed that?**

Direct attachment doesn't always help a routine. A routine's request that uses a federated connection, such as a gateway connected through **Federated agent access**, can be refused even with the bundle attached directly to the channel. This can happen in a channel that has a Slack guest under the **Channel only** setting, and in a Slack Connect channel shared with another company.

If the routine is still refused, set it up in a channel that has no guests and isn't shared, and attach the bundle directly to that channel.